A developer at a property management company, Noor, knows her tenant search should send back fewer records when a reply grows too large. She needs a simple procedure for deciding how many to keep.

The character-limit example in the mcp-builder skill's SDK v2 guide, in the anthropics/skills repository, halves the list repeatedly until the rendered text fits:

```typescript
let users = data.users;
let result = render(users);
while (users.length > 1 && result.text.length > CHARACTER_LIMIT) {
  users = users.slice(0, Math.ceil(users.length / 2));
  result = render(users);
}
```

`render(users)` builds the page and its text in the requested format, and `CHARACTER_LIMIT` is the cap on response length. Each pass keeps the first half, rounded up, and renders again, so the check always runs on the text the tool would send. The loop stops when the text fits or a single item is left.